A 404 is what the API returns when Anthropic has not enabled External Storage for an organization. External Storage is a bucket in the organization's own cloud account, written to by Anthropic with inference data. Anyone managing it with the Anthropic Terraform provider also has to supply an organization-level credential. Both conditions apply to the resource `anthropic_beta_external_storage`.